Two colleagues compare notes in September 2026. Devin's architecture studio is on the Claude Team plan and already builds prototypes by chatting with Claude. Amara owns her logistics company's Claude Enterprise organization, has never changed the setting, and her staff can't find the same thing.

The difference comes from plan defaults for Claude Design, the tool for creating designs, prototypes, and interactive microsites through conversation with Claude. It is offered on Free, Pro, Max, Team, and Enterprise plans. Team plans have it on by default, which explains Devin's experience. On Enterprise plans, the default switches to on as of October 15, 2026. Amara doesn't have to wait for that date, since owners can turn Claude Design on earlier. Anthropic advises setting up the organization's design system before opening broad access, because output is generic without one.